Whether your code holds the API key as a value determines how a Rust program creates its Claude API client. Holding the key means passing it in with `Client::new(key)`. Passing nothing means `Client::from_env()`, as in `let client = Client::from_env()?;`. Both belong to `anthropic::Client` in Anthropic's Rust SDK, which is in beta. A program with many call sites should still construct only one client and hand out clones of it.